When booksellers and buyers at a bookstore chain ask for a bigger Claude allowance, the finance manager wants a morning email summarizing who is asking. The developer was about to build a web form to collect the asks.

Claude Enterprise already records them: a request is created when a member clicks **Request more usage** in claude.ai. The Spend Limits API exposes these spend limit increase requests through two read endpoints. `GET /v1/organizations/spend_limit_increase_requests` lists them, which suits the email digest, and `GET /v1/organizations/spend_limit_increase_requests/{id}` fetches one, which suits a detail page linked from the email. The requests arrive with the context needed to decide on them.

Both endpoints are `GET` calls, so an Enterprise Admin API key with the `read:spend_limits` scope is sufficient for the digest job. The API isn't offered to Claude Console organizations.